**Q: Does the What If the Refiner Built This plugin actually involve testing with the person who uses the thing? What else does it cover?**

Yes. The Claude marketplace listing for What If the Refiner Built This, by Lex from SigmaStudioz, names a short trial with the real user as part of its approach. The listing describes four other elements alongside that trial. The clunky path is priced in your own numbers against the better option. The steps get fewer, with a sensible default and clear feedback. Each old check is kept or dropped on its record. Scattered tools are folded into one. These five elements are how the listing describes making something that already works quicker, clearer and harder to get wrong for its user.